The Savri Claude Connector, which connects Claude to the web analytics platform Savri, has five tools for sites and traffic data. They are `savri_list_sites`, `savri_get_stats`, `savri_get_pages`, `savri_get_referrers` and `savri_get_countries`. These five belong to a total of 15 tools in the connector; the remaining ten deal with properties, conversion goals and funnels.